A controller at an injection molding plant has been caught before by payment terms buried in a customer's request for quote. This time the buyer's cover sheet states a longer payment period than the plant normally grants, and she wants it noticed before a quote is built.

The Claude for Manufacturing plugin includes `customer-inquiry-intake`, a skill that extracts a request for quote into a consistent intake form. That form records the commercial terms as the customer stated them: payment, freight, packaging and liability. When a customer's terms conflict with the plant's standard terms, the skill tells Claude to flag the conflict and not to accept it silently.

The buyer's payment term appears on the form as written, traceable to the file and page it came from, and it is flagged as clashing with the plant's standard.